**Model IDs supported for thinking troubleshooting (Claude API)**

The Claude API's thinking troubleshooting guidance, which covers empty or missing thinking blocks, cut-off answers, lost cache hits and errors about thinking blocks, names twenty supported model IDs. Grouped by family, they are:

- Fable: `claude-fable-5-2`, `claude-fable-5-1`, `claude-fable-5`
- Mythos: `claude-mythos-5-2`, `claude-mythos-5-1`, `claude-mythos-5`, `claude-mythos-preview`
- Opus: `claude-opus-5-6`, `claude-opus-5-5`, `claude-opus-5`, `claude-opus-4-8`, `claude-opus-4-7`, `claude-opus-4-6`, `claude-opus-4-5-20251101`
- Sonnet: `claude-sonnet-5-6`, `claude-sonnet-5-5`, `claude-sonnet-5`, `claude-sonnet-4-6`
- Haiku: `claude-haiku-5-5`, `claude-haiku-4-5-20251001`

Only two of these IDs end in a date.